A security researcher has heard colleagues mention Claude Mythos 5.2. She can use Claude Fable 5.2 at work but has found no way to reach the Mythos model, and she suspects that her account is misconfigured.

Restricted access is by design. Claude Mythos 5.2, Claude Mythos 5.1, and Claude Mythos 5 have limited availability: only approved partners can use them, under limited access programs. They are Covered Models, Anthropic's term for Claude models whose capabilities are a substantial step up from prior generations and warrant additional safeguards.

If her organization wants to pursue access, it should contact its Anthropic account team, which handles inquiries about limited-availability models. In the meantime, Claude Fable 5.2, Claude Fable 5.1, and Claude Fable 5 are generally available Covered Models, offered in the Claude applications, Claude Platform, Amazon Bedrock, Google Cloud Agent Platform, and Microsoft Foundry.